**Quick one: to remove an attached file from a Managed Agents session with the Java SDK, I pass the session ID first, same as when adding it, right?**

The delete call is arranged differently. With `client.beta().sessions().resources().add`, the session ID leads. With the beta method `client.beta().sessions().resources().delete` in the Anthropic Java SDK, the first argument is the resource ID, and the session ID travels inside `ResourceDeleteParams`, from the package `com.anthropic.models.beta.sessions.resources`:

```java
import com.anthropic.models.beta.sessions.resources.ResourceDeleteParams;

client.beta().sessions().resources().delete(resource.id(), ResourceDeleteParams.builder()
    .sessionId(session.id())
    .build());
```

In this snippet, `resource` is the object returned when you added the file to the Claude Managed Agents session, and its ID looks like `sesrsc_01ABC...`. The call detaches that resource from the session.